**Code walkthrough: a Python handler for grader verdicts in Claude Managed Agents**

Outcomes in Claude Managed Agents (beta) are tasks graded against a rubric by a separate grader. Its events share the standard session stream with `agent.*` and `session.*` events, so a client that already calls `sessions.events.stream` or `sessions.events.list` only needs a filter on `type`. The handler below works on events in their JSON form, as dictionaries. `starts` is our own dictionary of earlier start events, keyed by event ID.

```python
def on_event(event, starts):
    if event["type"] != "span.outcome_evaluation_end":
        return
    start_id = event["outcome_evaluation_start_id"]
    start = starts.get(start_id) if start_id else None
    print(event["outcome_id"], event["iteration"], event["result"])
    if event["result"] == "max_iterations_reached":
        print("Grading finished; wait for the session to go idle")
    return start

on_event({
    "type": "span.outcome_evaluation_end",
    "id": "sevt_01jkl...",
    "outcome_evaluation_start_id": "sevt_01def...",
    "outcome_id": "outc_01a...",
    "result": "satisfied",
    "explanation": "All 12 criteria met: ...",
    "iteration": 0,
    "usage": {"input_tokens": 2400, "output_tokens": 350,
              "cache_creation_input_tokens": 0, "cache_read_input_tokens": 1800},
    "processed_at": "2026-03-25T14:03:00Z",
}, starts={})
```

The sample call shows the event's shape: its own `id`, a pointer back to the start event, the verdict with its `explanation`, token `usage` and a timestamp.

The `if start_id` guard matters. When an outcome is interrupted before evaluation starts, `outcome_evaluation_start_id` holds an empty string, which identifies no event and should never be used as a key.

The `max_iterations_reached` branch only prints a reminder. After that result the agent may still perform one last revision, which the grader will not score, and the session reaches `idle` afterward. Treating the verdict as the moment work stopped would be premature.